**What type should my permission callback have in TypeScript?**

*I've pulled my approval logic into a standalone function in a Claude Agent SDK project, and I'd rather not leave its parameters untyped. Does the package export a type for it?*

Yes. The TypeScript Claude Agent SDK exports `CanUseTool` from `@anthropic-ai/claude-agent-sdk`. Annotate your async function with it and pass the function in the query options as `canUseTool`:

```typescript
import type { CanUseTool } from "@anthropic-ai/claude-agent-sdk";

const handleToolRequest: CanUseTool = async (toolName, input, options) => {
  // Prompt the user here, then return allow or deny
  return { behavior: "deny", message: "User declined" };
};

const options = { canUseTool: handleToolRequest };
```

The callback's third argument, `options`, includes `{ signal: AbortSignal, suggestions?: PermissionUpdate[] }`. That gives you a cancellation signal and, optionally, proposed permission updates that avoid prompting the user again.